An internal developer portal at a bookstore chain is getting a "new project" button. The only secret in the portal's vault is the key that the recommendations service uses, and that key is tied to the one Claude project area where the service runs.

The button needs a different secret. On Claude Platform, workspaces (project areas) and organization members are managed at the organization level through the Admin API, and its workspace endpoints require Admin API credentials. Any key scoped to a single workspace, including a workspace key, doesn't work there. A Console Admin API key is accepted, and so is an access token with the `org:admin` scope. A personal or service account key scoped to the organization also works, within its owner's permissions. On Claude Platform on AWS and Claude Models on Google Cloud (Anthropic managed), the platform's own base URL and credentials are used instead.